An insurance-quote comparison site wants its agent to get access tokens from the company's OAuth service. Token signing is configured and the tool servers are allowed, yet the server rejects the new vault credential that the developer tries to create.

The feature is workload authorization grants on a self-hosted Claude Managed Agents server, which use vault credentials of type `wag`. Grants rest on three pieces of configuration:

1. The agent identity settings.
2. Entries in `mcp.allowed_hostnames` for the MCP servers.
3. `agent_identity.wag.authorization_servers`, the list of OAuth authorization servers to ask for an agent's access token.

The site is missing the third. Without that list, the server accepts no new `wag` credential, and calls under one already stored fail too. The list is file only, so no environment variable can supply it; it goes in the YAML settings file, followed by a restart.